A mobile developer often asks Claude Code to look up error messages on the web. She has read that some pages hide text aimed at AI agents, and she has started running the searches herself and pasting in only the lines she trusts.

Claude Code has a built-in feature aimed at this worry: web search summarization. Search results are summarized, and the raw content isn't passed directly into the context. This reduces the risk of prompt injection from malicious web content, where prompt injection means instructions embedded in content that the agent processes. The summarization lowers the risk without being a guarantee, and it concerns web search results specifically. Files and user input can also influence Claude Code's behavior, so defense in depth remains good practice alongside it.